Restricting a Python call to US data centers on Claude Platform on AWS, at 1.1x standard pricing, looks like this with Claude Opus 5.6:

```python
from anthropic import AnthropicAWS

client = AnthropicAWS()
message = client.messages.create(
    model="claude-opus-5-6",
    max_tokens=1024,
    inference_geo="us",
    messages=[{"role": "user", "content": "Hello!"}],
)
print(message)
```

The client picks up `AWS_REGION` and `ANTHROPIC_AWS_WORKSPACE_ID` from the environment. The model has to be Claude 4.6 or later, since an earlier one returns a 400 error for the geography argument. That argument, the line responsible for the US pinning, is `inference_geo="us"`.